**Send first, then read: a chat turn in two commands**

A chat turn with a Claude Managed Agents session consists of delivering a message and collecting the answer, and the `ant` CLI can do each half separately. Delivery is `ant beta:sessions:events send`, and collection is `ant beta:sessions:events list`. This pair is the route for an automated runner that has no interactive terminal. A person sitting at an interactive terminal can chat directly instead, using the command that requires one: `ant beta:sessions connect`.